`onNetworkQualityChange` is the network monitoring event in the Client View of the Zoom Meeting SDK for Web. It delivers an object with `level`, `userId` and `type: 'uplink'`. The level runs from 0 to 5: 0-1 is bad, 2 is normal and 3-5 is good. `onActiveSpeaker`, used for active speaker detection, delivers an array of objects holding a numeric `userId` and a string `userName`.

```javascript
ZoomMtg.inMeetingServiceListener('onNetworkQualityChange', (data) => {
  if (data.level <= 1) {
    console.warn('Poor network quality');
  }
});
```